**Pre-launch checklist for a Claude support ticket router**

Use this list before a Claude API classifier starts assigning intents (the category that describes what a customer wants) to live support tickets.

1. **Thresholds are established.** An evaluation script can report accuracy and cost per classification, but those two numbers do not say whether the router is good enough. A proper evaluation needs clear thresholds and benchmarks to compare them with. Thresholds let you judge methods at scale on impartial evidence and see which changes your requirements might call for.

2. **Each metric has its own target.** An example pair is 95 percent accuracy out of 100 tests, and an average 50 percent cut in cost per classification across 100 tests. The cost target is relative, so you need the cost of your current routing method as a baseline.

3. **Known edge cases have been reviewed.** Claude might misclassify a ticket when the customer only implies a need, when dissatisfaction pulls attention from the underlying problem, or when one interaction contains several issues. Look through your historical tickets for other patterns too, because your situation might have edge cases outside these three.

4. **The prompt addresses each edge case you expect.** The remedy to consider lives in the prompt: an explicit instruction, or an example that shows how Claude should handle the case.

5. **Further strategies have been weighed.** Standard prompt engineering techniques and guardrail implementation strategies are the baseline. In complex scenarios, three additions might help: a taxonomic hierarchy of classifiers, retrieval of examples from a vector database, and the explicit edge-case handling in items 3 and 4.